A compliance analyst tells the head of security that she could build her own tool for sorting vendor paperwork rather than wait months for engineering. He is unsure whether allowing that would just be one more unsanctioned AI project.

Jason Clinton's CISO guide to agentic AI describes how this went at Anthropic, where he is Deputy CISO. Non-engineers built the Governance, Risk, and Compliance (GRC) agents, using Claude Code, on an internal platform for hosting business apps. Clinton argues that people route around security because the sanctioned path is slow, and that this is the origin of most shadow adoption, the kind of use that has zero telemetry and generally no off switch. In his words, "A compliance analyst who can build the tool they need, where you can see it, isn't shadow adoption."